A messy Excel workbook with many tabs can be converted into clean tables on a company's data platform, and raw data can be carried through to a trusted report using plain language and the definitions a team already works with. Prophecy makes both claims for business teams, and both describe Prophecy DataGPT, its plugin in the Claude marketplace.